**Briefing: the On-Call Kit and its INC-2015 test fixture**

The On-Call Kit, published by Anthropic on GitHub as anthropics/oncall-kit, puts Claude in a team's incident channel. According to its README, when an alert fires Claude investigates and posts a first-pass diagnosis with a link behind every claim, a human decides what to do, and Claude then watches the fix land and writes down what was learned. Teams do not write the kit's playbooks from scratch, because a guided setup drafts them from the team's own incident history, including past alert threads. The README also states that the kit is a reference implementation, not maintained and not accepting contributions.

One file in the repository, `test-fixtures/corpus/threads/INC-2015.md`, has the look of such a past thread but is invented. It sits under the `test-fixtures` directory, and its title labels it "FICTIONAL — test fixture". The story it tells has the stages of an incident record: a bot announces that the `mq-depth` alert is firing, an engineer lists her investigation steps, she names a root cause of backpressure from an upstream CI slowdown, she records a fix of waiting and tuning the batch size, and she resolves the incident once metrics return to baseline.

None of this happened. The engineer's name, Priya Shah, the date of 2026-05-23 and the +33m mark on the closing message all belong to the fiction, so INC-2015 should not be cited as an actual outage or as evidence about any real system.